A museum's exhibit-app developer has two sets of mockups: older ones made on a separate Claude site for design work, and newer ones that Claude built inside ordinary conversations. The museum uses its own encryption key with Claude Enterprise, and he has labeled both folders the same way.

The labels should differ. With customer-managed encryption keys (CMEK) on Claude Enterprise, the organization's key encrypts artifact content in conversations and in the **Artifacts** tab. That covers Claude Design, Claude Slides, Claude Docs, Claude Data, Claude Motion, Claude Sheets, Claude Whiteboards, and design systems, which are in beta. His newer mockups fall in this group.

The older ones came from the standalone Claude Design app at claude.ai/design, which is retired. Data from that app might not be encrypted under the organization's key.